# Worked example: reading `claude plugin validate` output for a mod

A developer wants to know what a Claude Code mod hooks and touches before loading it. A mod is a plugin whose hooks module handles Claude Code events through JavaScript or TypeScript functions, and it needs Claude Code v2.1.287 or later. From the shell, the developer runs:

```bash
claude plugin validate ./first-mod
```

No session starts and the mod's code doesn't execute. The command checks the manifest and reads the hooks module with the same static analysis that Claude Code applies when loading a mod. For `first-mod`, a tool-call counter, the output includes:

```text
  ❯ ./register.js hooks: session.start, tool.call, command.run{command=tally}, ui.render{component=Spinner}
  ❯ ./register.js calls: $.command.register, $.ui.invalidate

✔ Validation passed
```

The output can include other kinds of lines:

- `env reads:` and `env writes:` name the environment variables that the module reads or sets with `$.env`.
- `state reads:` and `state writes:` name the `$.state` values that it reads or writes.
- `gating hook` names a hook that can refuse an action and says whether it has a `.catch` handler. `gating hook without .catch: tool.call` reports a `tool.call` hook that can refuse an action and has no such handler.

Static analysis finds these calls by how the code spells them. Each call to `$`, the mods API, has to appear in full as `$`, the namespace, then the method, as in `$.store.get('notes')`. Suppose the developer shortens the code with `const ui = $.ui`. The next validation run fails with `$.ui is used as a value`. Assigning `$` itself to a variable, destructuring `$` or a namespace, and indexing either with a computed name are also not allowed. Restoring the full call `$.ui.invalidate('ui.render')` removes the error.